**Screenshot in a failed tool result**

*Browser test tool. On failure I attach a screenshot to the `tool_result` so Claude can look at it. The Messages API returns 400. Fix?*

Drop the image and describe the failure in text. A `tool_result` marked as failed accepts only text in `content`, and any block of another type, such as an image, returns the 400 error "all content must be type `text` if `is_error` is true".

The wording names `is_error`, but the rule covers both ways of flagging a failure: `is_error: true` and `status: "failed"`, which is used with async tools. Switching from one to the other therefore won't let the screenshot through. Keep `content` non-empty after removing the image, because an empty failed result is rejected too.